Debugging an aquarium's water-quality agent, a developer notices that the job handler uses a different key from the one he exported in the shell. The call passes no arguments, so he needs to know where each value comes from.

The handler is `EnvironmentWorker.handle_item()` in the Python SDK, which services one already-claimed work item for a self-hosted sandbox in Claude Managed Agents. It fills in omitted values this way:

| Value | Fallback |
|---|---|
| IDs | `ANTHROPIC_WORK_ID`, `ANTHROPIC_ENVIRONMENT_ID`, `ANTHROPIC_SESSION_ID` |
| Key | the worker's own `environment_key`, then `ANTHROPIC_ENVIRONMENT_KEY` |
| Per-session secret | `ANTHROPIC_WORK_SECRET` |

The key is the one value with two fallbacks, and their order explains the symptom. His worker was constructed with an `environment_key`, which comes ahead of the exported `ANTHROPIC_ENVIRONMENT_KEY`. The method does not poll, so the item must have been claimed beforehand by `.run()` or the mid-level poller.